**Annotated code: a guarded rollback function in Python**

The function below reverts a live memory in a Claude Managed Agents memory store (beta) to an earlier state. Its `version_id` argument is a `memver_...` ID, which names a memory version: the immutable record that every mutation to a memory creates. Versions show who changed what and when, and they hold the snapshots that a rollback draws on.

```python
def roll_back(client, store_id, memory_id, version_id):
    version = client.beta.memory_stores.memory_versions.retrieve(
        version_id,
        memory_store_id=store_id,
    )
    mem = client.beta.memory_stores.memories.retrieve(
        memory_id,
        memory_store_id=store_id,
    )
    return client.beta.memory_stores.memories.update(
        mem.id,
        memory_store_id=store_id,
        content=version.content,
        precondition={"type": "content_sha256", "content_sha256": mem.content_sha256},
    )
```

**Why the function exists.** Memory stores offer no dedicated restore endpoint. A rollback consists of fetching the chosen version and sending its `content` through update, `POST /v1/memory_stores/{memory_store_id}/memories/{memory_id}`.

**Why it reads the live memory.** That read supplies the content hash for the `precondition`. With a `content_sha256` precondition, the update goes through only if the stored hash is still the one just read, so a write that lands after the read is not overwritten.

**What the caller does on a mismatch.** The update is not applied in that case. The caller reads the memory again and retries against the fresh state.

**Why the arguments are ordered this way.** In the Python SDK, `memories.retrieve()`, `update()` and `delete()` put the memory ID first and pass the store as `memory_store_id=`. By contrast, `memories.create()` takes the store ID first, as in `create(store.id, path="/preferences/formatting.md", content="Always use tabs, not spaces.")`. A variant of this function for deleted memories would call create and would need that other order.